By default the Claude API works on one request for 60 minutes, a limit known as the server timeout. A developer who wants requests to stop sooner can lower it to as little as 15 minutes, in whole minutes, with 60 as the highest accepted value. Doing so takes the Resumable Messages beta header, `resumption-2026-10-08`, plus an integer at the top level of the body in `server_timeout_minutes`:

```json
{
  "server_timeout_minutes": 15
}
```